**Q: I assumed Claude needs a personal access token with full rights to sync plugins from GitLab. Can I give it something narrower?**

You can. For a GitLab-synced organization plugin marketplace (in beta, on Claude Team and Enterprise plans), personal, group, and project access tokens are all accepted. The token's user must hold at least the Reporter role on the marketplace project and on any plugin source projects on the same host. The minimum permissions depend on the token type:

- Legacy (scoped) token: the `read_api` scope.
- Fine-grained personal access token: Project: Read, Branch: Read, and Repository: Read.

Broader rights are optional and only let Claude create the automatic-sync webhook itself: the Maintainer role on the marketplace project plus the `api` scope (legacy) or Webhook: Create and Delete (fine-grained). Without them, you add the webhook manually once.